# Design note: per-directory policies in Claude Approvals

Claude Approvals lets a directory carry its own rules beside the repository's root policy file. A billing service, for example, adds `services/billing/.claude/approvals.yml`.

**Scope of the directory's file.** Patterns under `paths` begin at the directory that holds the policy. Writing `api/**` in the billing file matches the files under `services/billing/api/`. Reusable values defined as `locals` in policy files higher up are available to the billing file as well.

**Choosing the deciding file.** Approvals works per changed file and walks upward from that file's directory. It stops at the first policy file that meets all of these conditions:

- It is enforcing.
- It covers the changed file.
- It contains a rule with a `verdict` key that applies to that file.

**Consequence for strictness.** The nearest policy file decides, and it is allowed to ask for less than the root does. A parent keeps influence in two ways. Its rules marked `nested: inherit` still count above the deciding file, and with `nested: bypass` a parent policy file can bypass the nearer one.

**Rollout order.** Every policy file has a `mode` of its own, either `enforce` or `observe`, where observing only shows what the rules would decide. If the billing file enforces while the root file still observes, no root rule counts under the billing file, and that includes the rules marked `nested: inherit`. A team that relies on an inherited root rule to constrain the billing directory therefore needs that root rule enforced.